**Spreadsheet for my Claude cost search has columns for model, effort and "cache on/off". Sensible?**

Drop the third column. In an eval-driven cost-reduction search, prompt caching is configuration. You get it working and keep it working; it isn't a lever you vary looking for a better value.

The reason is that cache health gates the accuracy of every cost measurement you take. A row measured with a broken cache reports a misleading cost for that model and effort pair. The dominant failure mode is silent invalidation, where the cache stops being read and nothing announces it.

A more useful column records whether the cache was healthy for each run, including whether `cache_read_input_tokens` was nonzero in the responses. Check it first, then again after every lever change.